A game studio's quest-design agent works on Claude Opus 5.6. For the cheap polishing steps at the end, the developer considers handing the conversation to Claude Sonnet 5.6, reasoning that two 5.6 models understand each other.

In preserved thinking, a model uses a replayed `thinking` block only if it reads blocks from the producing model, and here that runs one way. Both models read thinking from Claude Opus 5.5, Claude Sonnet 5.5, Claude Haiku 5.5, Claude Opus 5 and earlier Opus, Sonnet and Haiku models. Claude Opus 5.6 also reads blocks from Claude Sonnet 5.6, Claude Fable 5.2 and Claude Mythos 5.2.

No other model reads blocks from Claude Opus 5.6 or Claude Sonnet 5.6. Claude Sonnet 5.6 to Claude Opus 5.6 keeps the reasoning, and every other move away from either is a downgrade that drops it, including the planned handoff.